**Subagents already run in parallel. What does a workflow run give me that a roster doesn't?**

The difference shows once the pieces outnumber what the roster can run at the same time. In Claude Managed Agents (beta), a roster is the list of agents in `subagents.predefined_agents` that a coordinator delegates to, each working in its own thread. A session holds 25 child threads at once, so a coordinator facing 120 contracts would have to send them out in batches.

A dynamic workflow run avoids that. The agent writes a program, the server runs it in the background, and many agents work through all the pieces in phases without batching. Enable it with `"workflows": {"type": "enabled"}` on the `multiagent_20261001` type, which Amazon Bedrock doesn't accept. All those agents use tokens, so budget the session.